**Comparison: legal hold matters and shared spaces in the Zoom Team Chat API**

Legal Hold and Shared Spaces are two tags, or groups of related operations, in the Zoom Team Chat API. As the Team Chat reference in the partner-built Zoom plugin (repository anthropics/knowledge-work-plugins) lists them, both follow a similar pattern of a collection path and a path for one item.

Legal Hold has six operations, all beneath `/chat/legalhold/matters`. Shared Spaces has 13, all beneath `/chat/spaces`. The table sets the core operations side by side, with operation IDs in parentheses.

| Action | Legal hold matters | Shared spaces |
|---|---|---|
| List | `GET /chat/legalhold/matters` (`listLegalHoldMatters`) | `GET /chat/spaces` (`listSharedSpaces`) |
| Add or create | `POST /chat/legalhold/matters` (`addLegalHoldMatter`) | `POST /chat/spaces` (`createSpace`) |
| Get one | none listed | `GET /chat/spaces/{spaceId}` (`getASharedSpace`) |
| Update | `PATCH /chat/legalhold/matters/{matterId}` (`updateLegalHoldMatter`) | `PATCH /chat/spaces/{spaceId}` (`updateSharedSpaceSettings`) |
| Delete | `DELETE /chat/legalhold/matters/{matterId}` (`deleteLegalHoldMatters`) | `DELETE /chat/spaces/{spaceId}` (`deleteSpace`) |

In both tags, GET on the collection lists items and POST on the collection makes a new one, while PATCH and DELETE target a path that carries an ID. For a space, PATCH updates the shared space settings. One difference is that the reference shows a GET on `/chat/spaces/{spaceId}` but no GET on `/chat/legalhold/matters/{matterId}` itself.

The remaining operations account for the gap in size. Legal Hold's other two operations list and download a matter's files. Shared Spaces has eight more, which deal with a space's admins, channels, members and owner.